Some Claude products need to respond in full sentences, so returning lookup values like product IDs doesn't fit them. Such a product can still limit its output and stay non-promptable. It confines Claude's answers to content that the developer controls, and it verifies every reply against that content ahead of showing anything to the end customer. The Claude API feature used for that verification step is citations.